**Questions and answers: what identifies a self-hosted Claude Managed Agents deployment to Anthropic?**

*Does the `User-Agent` header reveal who we are?* No. It states the server software and its version on each model call and each request to list models, without identifying your deployment. Where it reaches Anthropic, as on calls to the Claude API and Microsoft Foundry, it can be used to count self-hosted Managed Agents usage. On Claude API calls, your organization is identified by the server's credential.

*What is `cma-server`?* It is a label that model calls can carry in the request body as `metadata.user_id`. Since it is identical on every server, it points to no deployment, user or session. If a proxy removes `User-Agent`, Anthropic can still count usage from this label on calls that reach it.

*Can we send our own value?* Yes, wherever the server sends the field. Set `inference.metadata.user_id` and your identifier replaces the label. A model gateway or proxy that relays the call to another provider can carry the field along. Your own proxy or gateway must accept the field on calls that include it, or all model calls fail.

*Can usage be traced to a single session?* When the Claude API is the inference provider (the service answering model calls), it can. The headers `anthropic-managed-agents-session-id`, `anthropic-managed-agents-agent-id` and `anthropic-managed-agents-environment-id` let Anthropic attribute usage at those three levels. The IDs encode their creation time but hold neither a name nor content. No setting disables the headers, and they go to whichever proxy or gateway `ANTHROPIC_BASE_URL` names.